**A leaked signing key and a plain-HTTP test address**

Wen accidentally commits the key that signs notifications from a Model Context Protocol (MCP) server to her agent. She fears that every feed is exposed. While fixing it, she also tries an `http://` callback address and is refused.

Both cases are covered by webhook mode in the MCP Events Extension (SEP-3415, created 2026-10-05, status Final). Signing secrets are supplied by the client and are per subscription, which limits the blast radius of a leak. Rotation is client-driven, so Wen's client initiates the change, and there is a dual-sign grace window. Asymmetric signing is optional defence in depth.

The refusal is by design. TLS is required to protect event payloads and `delivery.secret` from eavesdropping in transit. Callback URLs are `https` only, and a non-`https` subscribe is rejected.